# Runbook: three collection jobs around the Compliance API Activity Feed

Reading the Activity Feed requires the `read:compliance_activities` scope on a Compliance Access Key or Admin API key. A single pass over it does not capture everything, so this runbook splits the work.

**Job A: history backfill.** Request `GET /v1/compliance/activities?after_id={cursor}&limit=100` from the stored cursor, leaving out `after_id` when no cursor exists. Store `data`, move the cursor to `last_id` if that value is not null, and stop once `has_more` is false. Persist the cursor after the loop, when all pages are stored.

**Job B: late session deletions.** `ccr_session_deleted` marks the deletion of a session in the cloud. It may arrive hours or days after the session's chat is deleted by the Compliance API or the retention policy, stamped with the deletion time. Query past windows again and drop duplicates by `id`:

```bash
curl --fail-with-body -sS -G \
  "https://api.anthropic.com/v1/compliance/activities" \
  --data-urlencode "activity_types[]=ccr_session_deleted" \
  --data-urlencode "created_at.gte=2026-04-01T00:00:00Z" \
  -H "x-api-key: $ANTHROPIC_COMPLIANCE_ACCESS_KEY" \
  -H "anthropic-version: 2026-10-21"
```

On Claude Models on Google Cloud (Anthropic managed) and Claude Platform on AWS, use the platform's base URL and credentials in place of a key.

**Job C: current settings.** Call Get effective organization settings. The feed logs saved changes, such as `claude_organization_settings_updated`, and stays silent when Anthropic alters a default.

**Known blind spots.** A session deleted because a user deleted a scheduled task gets no `ccr_session_deleted` activity. Retention-policy deletions of chats, projects, and published artifacts produce no `claude_chat_deleted`, `claude_project_deleted`, or `claude_published_artifact_deleted` activity, so content may be gone without one. An admin's policy change does appear, as a `data_retention_periods` update in `claude_organization_settings_updated`.